**Q: I'm making a bot that talks to customers purely over SMS, and sending a text is a tool call. If Claude answers in plain text, nobody ever sees it. How do I stop that from happening?**

This is the case that `tool_choice={"type": "any"}` fits in the Claude API. The `tool_choice` parameter controls how Claude selects tools, and `any` requires a call to one of your tools while leaving the selection to Claude. It suits applications where Claude should never give a non-tool response, such as a chatbot whose only channel to the user is a text-sending tool. The default, `auto`, would let Claude reply without any tool.

Use a model that supports it: Claude Haiku 5.5 (`claude-haiku-5-5`) accepts `any`, but Claude Opus 5.5, Claude Sonnet 5.5 and Claude Fable 5.1 reject it with a 400 error.